**Q: My understanding is that I can use Claude Design straight from an ordinary chat with Claude and still edit on the canvas. Is that right?**

Yes, that's correct. Claude Design, Anthropic's tool for building visuals from a description, can be used in any conversation with Claude. That includes Claude Code and the Artifacts tab. All of its features come with it in those places, including on-canvas editing.

One place is not covered yet. Anthropic's Claude Design product page lists Claude Tag as "coming soon," so treat support there as announced but not yet available.